**Writing a Claude Code file rule for a folder name with parentheses**

A folder named `Finance (2024)` can be covered by a Claude Code permission rule with its name spelled exactly as it appears on disk: `Edit(./Finance (2024)/**)` matches it, parentheses included. A different outcome awaits an allow rule whose path can't be used as a pattern, because such a rule grants no approval at all. The syntax that a path has to satisfy is gitignore pattern syntax, which is how Claude Code interprets the paths written in its `Read` and `Edit` permission rules.